On a calm spring afternoon, Elena, a teacher preparing a coding demo, asks Claude for Desktop about weather alerts for her state. The weather server she built replies that there are no active alerts, and she starts combing through her code for a bug.

She can stop looking. In the weather server from the Model Context Protocol (MCP) "Build an MCP server" tutorial, the message "No active alerts for [STATE]" is not an error. It means simply that the state she asked about has no current weather alerts.

To see the `get_alerts` tool return actual alerts for her class, Elena can ask about a different US state, for example "What are the active weather alerts in Texas?", or check again during severe weather. The data comes from the US National Weather Service, so only US locations work.